# Briefing: The Unity Reference Map in the Zoom Plugin for Claude

The Zoom plugin is a partner-built Claude plugin in the `anthropics/knowledge-work-plugins` GitHub repository. Its README describes it as a plugin for planning, building and debugging Zoom integrations, one that routes a user into the right Zoom references without making them read the whole doc tree first. Inside its Video SDK skill, the file `partner-built/zoom-plugin/skills/video-sdk/unity/references/unity-reference-map.md`, titled "Unity Reference Map," covers the Zoom Video SDK for Unity.

**Where the map points.** The file lists two docs anchors, meaning the URLs it gives for Zoom's Unity documentation. The integration docs are at https://developers.zoom.us/docs/video-sdk/unity/, and the API reference index is at https://marketplacefront.zoom.us/sdk/custom/unity/index.html. The two sit on different hosts: the integration docs on `developers.zoom.us` and the API reference on `marketplacefront.zoom.us`.

**What it says to focus on.** Four API areas are singled out for attention when working with the Unity SDK:

1. Core SDK wrapper classes
2. Session context/init params
3. Audio/video helper wrappers
4. Delegate/event interfaces for participant/media state

**What was crawled.** A crawl summary closes the file. It records 98 reference pages crawled and 6 docs pages crawled, with 5 markdown files persisted from those 6 docs pages.

The map is short and works as an index. It gives the two URLs, the four focus areas and the crawl counts, and it names no individual classes or methods.